**Q: Path to Cowork's local data? I need both Mac and Windows.**

Cowork (local mode) keeps most of its data in the Claude Desktop data folder. On macOS, that folder is:

```
~/Library/Application Support/Claude
```

Windows has two possible locations. The second is for the installer downloaded from Anthropic:

```
%APPDATA%\Claude
%LOCALAPPDATA%\Packages\Claude_pzs8sxrjxfjjc\LocalCache\Roaming\Claude
```

Check both Windows paths for a `local-agent-mode-sessions` folder, which holds the Cowork task folders and the data that Cowork keeps between tasks, such as memory and plugins. Some Cowork data is outside the Claude Desktop data folder: the Cowork files folder (`~/Claude` by default) holds artifacts, scheduled tasks, and project files, and folders that a member connects to a task hold the member's own files.